**Q: We use Wealthbox. I assume looking up each spouse's contact record is enough to catch the estate tasks for a couple. Is it?**

No. The estate-and-tax-brief skill in Anthropic's Claude for Financial Advisors plugin tells Claude to query the CRM at both grains, or levels: the household record's own notes, tasks and events, and also those of each person contact. The skill explains that in Wealthbox a household is itself a contact with its own id, and the same list calls run against it. Estate items are routinely linked to that household record rather than to either spouse. A lookup limited to the individual contacts therefore misses those items silently, leaving them out of the brief's opening recap.